Over two years, a film-production scheduling agent collected many small tricks for tidying its chat history, written by people who have since left. The current owner must locate them, because Claude Mythos 5.2 has preserved thinking: the Claude API ties each `thinking` block's `signature` to every message before it, and altering a sent message invalidates later blocks.

Running `python3 shared/preserved-thinking-migration/prefix_diff.py --scan path/to/repo` surfaces these history-related patterns:

- slicing of the messages array
- tool results trimmed after the fact
- reminder tags stripped with a regex
- thinking blocks filtered out
- round trips through the app's own message model
- media caps
- URL re-signing

These are regex matches awaiting confirmation. The owner reads each location, then verifies it with the pair diff of consecutive requests or with the API's response before reporting it as a real edit.